The team behind a legal research assistant shortens long sessions with its own function, which rewrites bulky search results in earlier turns before each request to Claude. An engineer asks whether that rewriting could affect the thinking blocks, the reasoning content stored in assistant turns.

It can. On Claude models with preserved thinking, an edit that the client makes to an earlier turn can invalidate the thinking blocks in every assistant turn that follows it. Server-side context management on those same models never invalidates thinking blocks.

The fitting replacement is context editing on the Claude API, a beta feature enabled with the header `context-management-2025-06-27`. The team drops the rewriting function, leaves its stored history untouched, and passes `context_management={"edits": [{"type": "clear_tool_uses_20250919"}]}` to `client.beta.messages.create` in the Python SDK. The API then clears the oldest tool results itself before the prompt reaches Claude.